**Why Auto-fix may be unavailable or fail**

You may find that the **Auto-fix** toggle in a Claude Code cloud session can't be used, or that asking Claude to auto-fix a pull request ends in failure. One cause covers both symptoms. The toggle isn't available in a repository whose pull requests of yours are being worked on by PR Steward, and the request is unsuccessful for any pull request that PR Steward is currently watching.